# Bash checks compared with their prompt equivalents

When a Claude Code plugin moves from command hooks, which run scripts, to prompt-based hooks, which give an LLM natural-language criteria, each piece of bash logic needs a translation. The migration guide in the plugin-dev toolkit's hook-development skill (anthropics/claude-plugins-official) names three common patterns, each with a before and an after.

**String Contains → Natural Language.** The script looks for one substring and exits with code 2:

```bash
if [[ "$command" == *"sudo"* ]]; then
  echo "Privilege escalation" >&2
  exit 2
fi
```

The prompt names the category and gives examples: "Check for privilege escalation (sudo, su, etc)". It mentions `su`, which the bash test never listed.

**Regex → Intent.** Here the script matches file endings:

```bash
if [[ "$file" =~ \.(env|secret|key|token)$ ]]; then
  echo "Credential file" >&2
  exit 2
fi
```

Its replacement states the goal: "Verify not writing to credential files (.env, secrets, keys, tokens)".

**Multiple Conditions → Criteria List.** The script chains tests with `||`:

```bash
if [ condition1 ] || [ condition2 ] || [ condition3 ]; then
  echo "Invalid" >&2
  exit 2
fi
```

The prompt numbers the conditions and states the consequence: "Check: 1) condition1 2) condition2 3) condition3. Deny if any fail."

The patterns differ in what they start from. The first begins with a literal string, the second with a regular expression, and the third with a compound `if`. In the first two, the prompt describes a kind of risk and keeps the old literals as parenthetical examples. In the third, the separate conditions survive as numbered items, and the prompt spells out that one failure means denial.